**Q: I'm new to background subagents. I watched one run a long test command, and after a few minutes the command got moved to the background without me asking. Why?**

Claude Code does that on purpose. Version 2.1.318 (November 4, 2026) changed background subagents so that they move a shell command to the background after it has run for 3 minutes. The release applied this on all providers, so it does not depend on which one you use.

The reason is the prompt cache. Moving the command to the background keeps the prompt cache from expiring while the command runs. Any shell command that a background subagent starts and that runs past 3 minutes, such as a slow test suite or build, gets this treatment.